The practice profile of the Litigation Counsel Plugin (litigation-legal), part of Anthropic's claude-for-legal repository on GitHub, is the file `~/.claude/plugins/config/claude-for-legal/litigation-legal/CLAUDE.md`. It holds the house-level risk calibration, dispute landscape and style that persist across every matter. According to the plugin's README, the profile is not static and improves as the plugin is used. The plugin's skills contribute to this by telling the user when an output relied on a default that should be tuned.